Having a standard Claude Enterprise plan does not, on its own, put an organization's features under a Business Associate Agreement (BAA) with Anthropic. Coverage depends on the person who holds the Primary Owner role doing two things: turning on HIPAA compliance and accepting the BAA. Both can happen in one flow, because the agreement can be accepted during activation. The place to do it is the "Data and privacy" area of the HIPAA-ready Claude Enterprise organization settings.